Nearly every case already passes for a Claude-powered summarizer of hotel reviews, but the summaries read flat. The developer wants the judged quality score to rise while the pass rate stays put, and she worries that the winning round will be chosen by pass rate because the report displays it on top.

Eval hill-climbing (run the eval, read failures, change the codebase, rerun) handles this with the `goal` field in its state file, `_state.json`. The field records the metric or perf field being optimized, its direction and the metrics that must hold, so `best` is picked against the goal and not blindly against the report's headline metric. Hers would be:

```json
{ "goal": {"target": "quality", "direction": "higher", "hold": ["pass"]} }
```

A loop raising pass rate at steady cost would record `{"target": "pass", "direction": "higher", "hold": ["cost_usd"]}`.